Reporting a deploy or a config change to PagerDuty is done with a change event. Its body contains `routing_key`, a `payload` holding `summary`, `source`, `timestamp` and `custom_details`, and `links`, whose entries have `href` and `text`. According to the claude-tag-plugins `pagerduty-api` skill, the Events API v2 endpoint that accepts it, under `https://events.pagerduty.com`, is this one:

```
POST /v2/change/enqueue
```